**Delist plugin**

**Delist plugin** asks Anthropic's directory to stop listing a plugin that is live. To find it, open the plugin from **Submissions** in the developer portal at claude.ai/directory/manage and open the menu in the page header. The removal can take time to reach every Claude app. People who already installed the plugin stop getting updates, and their copy may be removed.